**How Claude Code runs the `awsCredentialExport` command**

`awsCredentialExport` is the Claude Code setting, used with Amazon Bedrock, for a command that prints AWS credentials. Claude Code captures whatever the command outputs and does not display it. The command also runs without a terminal (TTY): standard input, standard output, and standard error are all unattached to one. The setting goes in the Claude Code settings file.